# Troubleshooting: the scope list on a tunnel connector is wrong

**Applies to:** Claude Enterprise connectors for MCP servers behind an MCP tunnel, added with **Tunnel OAuth configuration**, the connector setting that holds the OAuth URLs and scopes.

**Situation A: `offline_access` is missing.** The **Requested scopes** field lists what Claude asks for at sign-in, separated by spaces. When the authorization server's metadata lists `offline_access`, include it so that members stay connected, as in `openid docs:read docs:write offline_access`.

**Situation B: a scope is outside what Claude registers.** With dynamic client registration, Claude registers the scopes named in the MCP server's `401` response. When that response names none, Claude takes `scopes_supported` from the MCP server's protected-resource document. Every entry in **Requested scopes** has to be in that set. If you need a scope beyond it, use your own OAuth client.

**Changing client type affects another field.** Dynamic client registration requires **Registration endpoint (optional)**, for example `https://auth.abc123.tunnel.anthropic.com/oauth/register`. With your own OAuth client, that field must be empty, so clear it from the value list when you switch.

**Fix.** None of these values can be changed on an existing connector.

1. Correct the values and check them all, since they lock again once the connector is added.
2. Send an Owner the corrected values, the authentication settings to choose, any OAuth client ID, and the connector URL. That URL is the MCP server's tunnel hostname followed by its path, such as `https://docs.abc123.tunnel.anthropic.com/mcp`.
3. Have the Owner remove the connector and add it again.
4. Tell members beforehand, because removing a connector means each of them has to connect again.